**Q: I'm new to this plugin. A colleague said the skills that data-context-extractor generates follow set standards for documenting tables, metrics and entities. Is that correct?**

Your colleague is right. The data-context-extractor skill, which ships in the data plugin of Anthropic's anthropics/knowledge-work-plugins repository, is a meta-skill: it extracts company-specific data knowledge from analysts and generates a tailored data analysis skill. Its Reference File Standards describe what the reference files in that generated skill should include, and they cover three kinds of documentation: table documentation, metrics documentation and entity documentation. Each kind has its own list of fields. For example, table documentation includes a Primary Key, metrics documentation includes a Formula, and entity documentation includes ID Field(s).